A real estate agent would like help answering clients and scheduling meetings with colleagues, but he has one hesitation. Could an assistant send a message or book a meeting before he has read it?

In Claude for Outlook, announced by Anthropic in public beta, sending stays with the user. Replies that Claude writes land as drafts in Outlook's compose pane, with the recipients, subject and body already filled in. Calendar invites check attendee availability and then open in Outlook's native event form, the app's own form for creating events. The agent reviews every reply and every calendar invite in those familiar places, and nothing goes out until he clicks send.